# The `phone:write` scope in Zoom's classic OAuth scopes

The Zoom plugin in the anthropics/knowledge-work-plugins repository (under `partner-built/zoom-plugin`) is a Claude plugin for planning, building and debugging Zoom integrations. Its oauth skill includes a reference of classic OAuth scopes, in which each scope, a named permission, has a one-line description and a list of associated APIs. The scope `phone:write` is described as "View and manage your phone information". Its administrative counterpart, `phone:write:admin`, reads "View and manage all users' phone information".

The APIs listed under `phone:write` fall into four groups.

**Messaging and fax.** Three entries concern outgoing communication: "Post SMS message", "Send fax" and "Upload fax file".

**Numbers, plans and profiles.** The scope is associated with assigning a phone number to a user and unassigning a phone number. A user's calling plan can be assigned, updated or unassigned. The list also includes updating a user's profile and profile settings, and adding, updating or deleting a user's shared access setting.

**Call records.** Deletion APIs exist for a user's call log, a user's call history, a call recording and a voicemail. Three update APIs sit beside them: "Update Voicemail Read Status", "Update Recording Status" and "Update Auto Delete Field".

**Audio, line keys and call filtering.** Audio items can be added, updated and deleted, and one API adds an audio item for text-to-speech conversion. Line key positions and settings can be batch updated, and a line key setting can be deleted. The remaining entries add or remove phone numbers for users' customized outbound caller ID, and add or delete an extension's inbound block rule.